A custom `/drift-review` skill in Claude Cowork, saved from a design system drift review, carries a team's tokens, component map, severity scale and exception list. It can be shared with teammates. Once shared, every squad gets the same review on every pull request, and the design-system team stops being the bottleneck for the question "is this on-system."